**Q: Am I right that Datadog's endpoint for listing teams is singular, `/team` rather than `/teams`?**

Yes. The Datadog REST API reference in the `datadog-api` skill of Anthropic's claude-tag-plugins repository lists `GET /api/v2/team` as the call that lists teams. To see who belongs to one team, put its ID in the path: `GET /api/v2/team/{id}/memberships` returns that team's membership. Roles sit on a separate, plural path, and `GET /api/v2/roles` returns the RBAC (role-based access control) roles.

```
GET /api/v2/team                    # list teams
GET /api/v2/team/{id}/memberships   # team membership
GET /api/v2/roles                   # RBAC roles
```

All three are v2 endpoints.